Spelling matters when an eval runner logs performance data for a Claude app, because the `/claude-api build-eval` full viewer matches keys exactly. Its default columns come from `latency_s`, `tool_calls`, `web_searches` and `usage`, the last containing `input_tokens`, `output_tokens`, `cache_read_input_tokens` and `cache_creation_input_tokens`. A flow with no tools might skip some of these, or might have different per-case fields that matter more. To avoid a table of zeros in such a flow, the measured fields are declared in `_state.json` through the `perf_fields` list.